The alts-brief skill in Anthropic's Claude for Financial Advisors plugin limits how Claude questions a platform that answers in prose during an inline read, one Claude finishes itself rather than through a subagent. Claude asks one question naming every field. If fields are left out and the answer returned a session or conversation id, it asks once more on that id, naming only the missing fields. With no id, it asks nothing further. A new conversation, two questions at once in one conversation, and a second follow-up are all ruled out, so a field still unstated is not available.